A marketing analyst on the Pro plan keeps bumping into her Claude usage limits by late afternoon. Her idea for stretching them is to stop typing and hold her longer brainstorming sessions out loud, assuming that spoken chats are tallied separately or not at all.

That workaround won't help. Conversations in voice mode, the Claude feature for speaking to Claude and hearing its responses, count toward a user's regular usage limits, which are based on the subscription plan. Her spoken brainstorm draws on the same Pro limits as her typed chats.

Voice mode is still worth using when her hands are occupied, and it is available on the Free, Pro, Max, Ultra, Team, and Enterprise plans. She should simply include her voice conversations when planning how much she can use Claude.